**Cost bands in a Claude model × effort grid**

A cost band is the range of measured costs that one Claude model tier covers as its effort setting goes from low to high. Inside a single tier's row, cost rises with effort, a regularity measured in every row of both programs studied. Between tiers the picture is looser, because the measured bands can overlap. A tier's position in the lineup therefore does not settle whether one of its cells is cheaper than a cell in another row.